`id-token: write` and `contents: write` are the two permissions a GitHub Actions job needs to run `ant apply`, the `ant` CLI command that syncs Claude API resources with files. The first lets the job request its identity token; the second lets it push the `claude-lock.json` commit. The workflow fires on pushes to `main`, ignores the lockfile path so that commit cannot retrigger it, and runs in an environment protected with required reviewers and limited to `main`.

```yaml
on:
  push:
    branches: [main]
    paths-ignore: [claude-lock.json]
jobs:
  apply:
    environment: agents-prod
    permissions:
      id-token: write
      contents: write
```